Watching `updated_at` will not reveal changes to the monthly spend cap that Anthropic sets for a Claude Console organization. For that cap, whether derived from the usage tier or granted higher by Anthropic, both `created_at` and `updated_at` equal the organization's creation time, even when `amount` moves. The Claude API gives this read-only scope the type `usage_tier`. It is among the scope types of List Effective Spend Limits, though that endpoint supports only Claude Enterprise organizations.